**File and byte limits for `REVIEW.md` includes**

The root `REVIEW.md` that configures Claude Code's Code Review has two limits on what its `@` lines can include. It can include at most eight different files, and `REVIEW.md` together with the included files must stay under 150,000 bytes. Code Review doesn't cut a file short: one that would reach the byte limit is skipped whole. The review's check run reports how many include lines were skipped for either limit.